**Why a served subpoena is classified first**

Different kinds of subpoena follow different rules, so a responder needs to know which kind has arrived. Five categories cover this sorting: third-party documents (civil), third-party deposition, party, civil investigative demand from a regulator, and grand jury. That scheme belongs to Step 1 of `subpoena-triage`, a skill in the litigation-legal plugin of Anthropic's claude-for-legal repository. The category alone does not settle the details, because the skill requires them to be checked against the procedural rule for the forum that was researched earlier, in Step 0.